Collecting a full month of payroll totals from QuickBooks Payroll takes two inputs. The payroll summary export supplies the month's earlier runs, and the latest run is fetched with `qbo_payroll_get_company_last_payroll_run`. This arrangement should be confirmed before the first close, according to the skill that prescribes it: month-end-prep, in Anthropic's Small Business plugin, where it forms the QuickBooks Payroll branch of Step 5a, the payroll cross-check that Claude runs against the ledger.